**Letting Claude recover from a failed MCP tool call**

Waiting for an exception will not reveal a tool failure in the example Kotlin Model Context Protocol (MCP) client on protocol version 2025-11-25, since `callTool` returns a result even when the tool fails. The failure shows up as a flag on that result. Relaying it with the tool's message gives `claude-haiku-5-5` the chance to see what went wrong and take another approach. The flag is `result.isError`, and one line on the `ToolResultBlockParam` builder passes it on:

```kotlin
.apply { if (result.isError == true) isError(true) }
```